**How do I disconnect a connector in Claude Desktop? I can't find a Connectors tab.**

Start in the sidebar of the Claude Desktop app and click **Customize** or **Plugins**. Open the **Connectors** tab there to manage or disconnect your connectors, which are MCP servers set up through a graphical flow. Since no **Connectors** tab shows for you, look in the **Your plugins** section, where your connectors are listed in that case. To confirm what a particular Code tab session has, you can ask Claude which connectors are configured in it.